A developer adapting a teaching assistant for a tutoring company wonders whether he can let it skip the standards lookup when a lesson topic seems familiar, to shave a few seconds off each request.

The `k12-lesson-differentiation` skill, in Anthropic's anthropics/k12-teacher-skills repository, does not permit that. The skill builds tiered versions of an existing lesson, and its reference file `learning-commons-kg.md` tells Claude that calling the Learning Commons Knowledge Graph is mandatory whenever the connector is connected. The calls come before drafting. The file's wording is direct: "Calling the KG when connected is mandatory; not calling it is a critical failure." The Mathematics sequence repeats the warning: "Not calling when connected is a critical failure." The obligation depends on the connection. Without the connector, the file is skipped and SKILL.md Step 2 supplies the fallback.